**Why did AppFolio go through Amazon Bedrock to get Claude?**

Two reasons came up in Anthropic's case study on AppFolio, a real estate software company: security and fast model testing. Chief Scientist Christfried Focke put it this way: "The security part is very important, as well as being able to test models quickly." On testing, he said, "Amazon Bedrock lets us test new models the day they're released. It's become an essential part of our development process." The case study adds that AppFolio's centralized infrastructure, combined with Amazon Bedrock's broad set of capabilities, lets the company rapidly test and deploy new AI features while maintaining enterprise-grade security and compliance.